**We're on Claude Platform on AWS and want zero data retention. Should I use the same sales contact as direct API customers?**

Your route is different: speak to your Anthropic account representative. The same goes for customers on Claude Models on Google Cloud (Anthropic managed).

The Anthropic sales team, reachable at `https://claude.com/contact-sales`, is the contact for customers who use the Claude API directly and want zero data retention (ZDR). Claude in Microsoft Foundry has separate guidance on legacy zero data retention (Legacy ZDR), which also explains where ZDR is enabled on that platform.